**`prefix_diff.py` printed one line ending in `(tool_result) changed at char N` and another with `(tool_use) changed`. Same bug?**

Those are two different breaks of Claude API preserved thinking, the check that the history before a replayed thinking block is unchanged. The script compares two of your requests and attributes each difference.

`messages[i] (user) content[j] (tool_result) changed at char N` corresponds to the pattern `tool_results_rewritten`. The usual cause is truncation code that reaches back into earlier turns and shortens tool output that was already sent.

`content[j] (tool_use) changed` corresponds to `tool_use_rewritten`. Search for input normalizers, or `to_dict` applied to tool calls, that alter the arguments before replay.

Fix the first by bounding output before its first send, and the second by echoing `tool_use.input` exactly as received.